**Drafting the handoff email for linking our Azure subscription to Anthropic. Who gets what?**

Split the setup that Anthropic's Verification Portal shows by role:

- **First command:** someone with a Microsoft Entra role such as Cloud Application Administrator.
- **Second command:** a subscription owner.

Put the directory (tenant) ID in the email along with the commands. Ask the recipients to run the commands exactly as the portal shows them, for the subscription you entered, because verification checks for exactly that setup. They may want to know the effect: Anthropic receives the Reader role on the subscription, which can view resources, settings and some data such as logs.